Two colleagues at a nonprofit hit the same snag in one week. Sofia works on a Mac and Bram on a Linux desktop, and after signing in with claude.ai each of them saw a Claude Code message starting with `Couldn't save your login`. Bram asks whether Sofia's fix applies to him.

The error means that Claude Code couldn't save the login to its credential store, so the login didn't complete. The remedy depends on the platform:

- On macOS, unlock the login keychain, then run `/login` again.
- On other platforms, run `/login` again.

Sofia needs both steps in that order, because on macOS the error can occur when the login keychain has locked, for example on sleep or idle. Bram goes straight to `/login` at the Claude Code prompt.